**Finding out who sent a flagged message**

A flagged message read through Get Review Item (`GET /v1/compliance/review/items/{item_id}`, beta, in the Claude API's Compliance API) may be attributed to a user (`user_actor`, giving `user_id` and `email_address`), a service account (`service_account_actor`, giving a `svac_...` value in `service_account_id`) or a cloud identity (`federated_actor`). When neither a user nor a service account is attributed, the API key can stand as `api_actor` with `api_key_id`. This attribution lives in the `actor` field, which is null if no sender was recorded and may gain further types.